Fact-checking a Claude Cowork deliverable starts with asking Claude to identify the documents it pulled from. The user then checks those documents personally to confirm that the facts and figures Claude referenced are correct. Any specific date, name, or quote that cannot be traced back to an input is a warning flag, not a feature of the work.